The Keycloak administrator's work for self-hosted Claude Managed Agents workload authorization grants has a one-time part and a recurring part. The realm is set up once. Its scopes and agents are added afterward, and the steps for adding them are repeated whenever a new scope or a new agent appears. Any Keycloak default that the setup steps do not change should stay as it is.